Sam keeps a lookup table in his event-ticketing agent that decides, model by model, whether to attach the flag for reasoning between tool calls. He fears the flag will break requests to models that don't use it.

On most platforms the table can go. The flag is the `interleaved-thinking-2025-05-14` beta for extended thinking, which is deprecated. The Claude API, Amazon Bedrock (`bedrock-mantle`), Claude Platform on AWS, Claude Models on Google Cloud (Anthropic managed), and Claude Models on Google Cloud (Google managed) accept it with any model. Where it has no effect, as on Claude Opus 4.6, they ignore it.

For Amazon Bedrock (`bedrock-runtime`), Sam places the beta in the request body, inside the `anthropic_beta` array:

```json
"anthropic_beta": ["interleaved-thinking-2025-05-14"]
```